**Q: Telling Claude to be brief and changing `max_tokens` both control output length. Aren't they the same lever?**

They do different jobs on the Claude API. Asking for shorter answers is the money saver: in Anthropic's tests it produced 39% fewer output tokens and about 13% lower cost, with faster responses and no quality cost. Raising `max_tokens`, the cap on output, saves nothing, but it can lift quality. With the cap at 64,000, up to 57 points more tasks were solved on one coding benchmark, while another benchmark showed no gain. Cost per solved task did not rise at that setting, and latency was neutral. Use the brevity request to trim the bill and the higher cap to try for more solved tasks.